**`CLAUDE_CODE_MAX_RETRIES`**

`CLAUDE_CODE_MAX_RETRIES` is the Claude Code environment variable that sets the number of retry attempts. Its default is 10 and its cap is 15. Lowering it makes failures surface faster in scripts:

```bash
export CLAUDE_CODE_MAX_RETRIES=2
```

The rules change on v2.1.199 or later when `CLAUDE_CODE_RETRY_WATCHDOG`, the setting for unattended sessions, is set. The cap of 15 then doesn't apply, and the default becomes 300 for transient errors other than capacity errors (`429` and `529`).